# Troubleshooting: porting a vault credential deletion to Claude Platform on AWS

**Situation.** A curl command that deletes a vault credential through the Claude API's beta Delete a Credential endpoint was written for another platform, and it now has to run on Claude Platform on AWS. Compare it with this request:

```bash
curl https://aws-external-anthropic.$AWS_REGION.api.aws/v1/vaults/$VAULT_ID/credentials/$CREDENTIAL_ID \
    -X DELETE \
    -H 'anthropic-version: 2026-10-21' \
    -H 'anthropic-beta: managed-agents-2026-04-01' \
    --aws-sigv4 "aws:amz:$AWS_REGION:aws-external-anthropic" \
    --user "$AWS_ACCESS_KEY_ID:$AWS_SECRET_ACCESS_KEY" \
    -H "x-amz-security-token: $AWS_SESSION_TOKEN" \
    -H "anthropic-workspace-id: $ANTHROPIC_AWS_WORKSPACE_ID"
```

**Check the host.** It is `aws-external-anthropic.$AWS_REGION.api.aws`, and the same region variable appears again in the `--aws-sigv4` value.

**Check the authentication.** The AWS request is signed with SigV4, the AWS request-signing scheme. It passes the access key ID and secret access key through `--user`, and the session token through `x-amz-security-token`. It has no `Authorization: Bearer` line.

**Check where the workspace is named.** A command taken from Google Cloud (Anthropic managed) has the project and workspace inside its path, as `/v1/projects/{project}/locations/global/workspaces/{workspace}/invoke/v1/vaults/...`. The AWS path starts at `/v1/vaults/`, and the workspace ID moves into the `anthropic-workspace-id` header.

**Check the Anthropic headers.** The endpoint accepts three optional headers: the string `anthropic-version`, the string `anthropic-workspace-id`, and `anthropic-beta`, an array of AnthropicBeta values. The AWS request above sends all three. Its version and beta values, `2026-10-21` and `managed-agents-2026-04-01`, match those in the example requests for the direct Claude API and for Google Cloud, so these two lines carry over unchanged.